**Writing the Python entrypoint for a per-session self-hosted sandbox**

In Claude Managed Agents (beta), a self-hosted environment runs tool execution on your own infrastructure. One deployment pattern starts a fresh container for each claimed work item. Inside that container, a short Python program builds an `EnvironmentWorker` and calls `handle_item()`, which services one already-claimed item and reads its IDs and per-session secret from the forwarded `ANTHROPIC_*` environment variables.

```python
import asyncio, contextlib, signal
from anthropic import AsyncAnthropic
from anthropic.lib.environments import EnvironmentWorker


async def main() -> None:
    async with AsyncAnthropic() as client:  # no credential here: the worker uses the work secret
        task = asyncio.create_task(EnvironmentWorker(client, workdir="/workspace").handle_item())
        loop = asyncio.get_running_loop()
        for signum in (signal.SIGINT, signal.SIGTERM):
            loop.add_signal_handler(signum, task.cancel)
        with contextlib.suppress(asyncio.CancelledError):
            await task


asyncio.run(main())
```

1. Open the client without a credential. The worker authenticates with the work secret, delivered as `ANTHROPIC_WORK_SECRET`.
2. Run `handle_item()` as a task so that SIGINT and SIGTERM can call `task.cancel`, and suppress the resulting `CancelledError` while awaiting it.
3. Make `/mnt/memory` writable in the image if sessions attach memory stores, which are Anthropic-held directories of files copied into the sandbox. A bind mount to the host is unnecessary, because the worker uploads changes before the sandbox exits and a discarded container leaves nothing behind to clean.
4. End a container early by sending one of the handled signals. Cancellation lets the memory upload run, and a kill does not.
5. Confirm that the secret actually reaches the container. With memory support enabled, a work item for a session with stores fails when it carries no `secret`; the worker does not fall back to running without memory.